`cosmic-database` and `tcia-database` are the oncology skills in Anthropic's Claude Science app, part of its library of pre-built Python skills that work if enabled. `cosmic-database` searches COSMIC for somatic mutations, the Cancer Gene Census, mutational signatures or fusion events, and it requires institutional authentication. `tcia-database` pulls DICOM imaging series from public cancer imaging collections in The Cancer Imaging Archive for radiomics or model training.